**`auto-release.yml`**

`auto-release.yml` drives the automatic release of the Claude Agent SDK for Python. After a commit that bumps the bundled CLI version is pushed, the `Test` workflow runs, and on its successful completion `auto-release.yml` fires via `workflow_run`. It verifies the trigger commit message and confirms that `_cli_version.py` changed. It then reads the current SDK version from `_version.py`, increments the patch number (for example `0.1.24` → `0.1.25`), and calls the reusable workflow `build-and-publish.yml`.